**I've just started in sales and my team mentioned the Common Room connector for Claude. Am I right that I can ask about an account in ordinary language, without learning some query syntax?**

Yes, that's right. According to Common Room's listing in the Claude marketplace, the connector handles three kinds of lookup "all through natural language": researching accounts and contacts, surfacing buying signals, and browsing activity history. In practice you would write your request to Claude as a normal sentence. You might ask it to research a particular account and the contacts there, to show which buying signals have appeared, or to go through the activity history before a call.